Rafael's analytics team has its own key for a reporting host, attached to `#analytics`, while the workspace carries a general key for the same host. He notices that some of Claude's requests from the channel go out with the team key and others with the workspace key.

Claude Tag has a fixed rule for this. When two bundles (grouped sets of access) each carry a credential for the same host, Claude uses the one from the narrowest scope: channel beats workspace, which beats **Slack**, the scope covering every connected workspace and channel.

That order applies only to requests a credential covers. A credential can be limited to certain paths or HTTP methods on a host. Rafael's channel key is limited to a few paths, so for any other request to that host Claude uses the next credential that covers it, in the same order: here, the workspace key.